**I moved to message threads, so the conversation isn't resent anymore. Can I drop `cache_control` now?**

Keep it. Message threads, a beta Claude Platform feature, do end the resending of the conversation for as long as a thread lasts. The benefit is a shorter time to first token, meaning the response begins sooner. Cost does not fall, because the model continues to read the entire conversation on each request.

Prompt caching is what makes that reading cheaper, by billing the repeated prefix at the model's cache-read rate instead of the input price. Include `cache_control` on every request in a thread, and think of threads as a latency feature and caching as the cost feature.